Part of a product's Claude API traffic may stay on the developer's own bill even when customers are willing to pay. That happens for a request to an endpoint that can't bill a customer, Claude Managed Agents being one, and for a customer whose organization isn't billable this way. The remedy is the same each time: send the request as developer-paid, by setting `bill_to` to `self` in `billing_policy` or omitting `billing_policy`. These are coverage gaps of Linked billing (beta). Organizations that Anthropic has limited to billing customers can't pay for requests themselves.